While tidying an inherited device profile, a systems administrator at an architecture firm finds a gateway switch marked as deprecated. It is off, and she wants to know what it does and which control replaces it.

The switch is `inferenceGatewayAutoModeServerChecks` in Claude Desktop on 3P, a boolean key labeled **Server-side Auto mode checks** and available since version 4.16336.0. When on, it sends session details, such as rules, folder paths and a user name, so that the inference provider checks risky actions.

For Auto mode, the key is deprecated in favor of the **Allow Auto mode** setting. Leaving the old key off will cover only shell commands outside Auto mode. An administrator who wants session details kept from the provider in Code should turn off **Allow Auto mode** instead of relying on the deprecated key.